AI Fluency, as Claude Academy's "AI Fluency: Framework & Foundations" course defines the term, is the ability to collaborate with AI systems in ways that are effective, efficient, ethical, and safe. The definition has four qualities, and all four belong to it. It describes how a person engages with AI systems, which matches the course's focus on human-AI collaboration.